claude-md-improver, the CLAUDE.md auditing skill in the CLAUDE.md Management plugin of anthropics/claude-plugins-official, does not put its templates in the main SKILL.md file. It points instead to `references/templates.md`, which holds CLAUDE.md templates organized by project type. Templates matter to the skill because its description says it evaluates the quality of CLAUDE.md files against templates.